**One choice from readable values in MCP**

When a user should pick one value and the values already read well on screen, the simpler Model Context Protocol (MCP) schema is a string type with an ordinary JSON Schema `enum` array and no per-value titles:

```json
{
  "type": "string",
  "title": "Color",
  "enum": ["Red", "Green", "Blue"]
}
```

Here `type` and `enum` are required, and `title` and `description` may be left out. SEP-1330, created on 2025-08-11, named this shape `UntitledSingleSelectEnumSchema`. As a Final proposal kept for the historical record, SEP-1330 yields to the current MCP specification and changelog.